**Who refuses outsiders when `roles` is ignored**

On a self-hosted Claude Managed Agents server that trusts an identity provider shared with other organizations, the `roles` entries are normally what blocks outsiders. A carefully written `roles` list offers no protection, however, in a setup where the server never reads it. That is the case once the built-in roles are replaced by an authorization service of your own, which then carries the job of rejecting outside callers.